`"type": "limited"` under `networking` (`Networking` in C# and Go) restricts a Claude Managed Agents (beta) cloud environment, and `allowed_hosts` (`allowedHosts` in Java and PHP, `AllowedHosts` in C# and Go) should name only the hosts the agent needs. Send the setting in each create request, because a request without `networking` might get `unrestricted`. In the Python SDK:

```python
environment = client.beta.environments.create(
    name="support-agent",
    config={
        "type": "cloud",
        "networking": {
            "type": "limited",
            "allowed_hosts": ["help.example.com"],
        },
    },
)
```